**The `nothing to resume` error**

`nothing to resume` is the error Claude Code returns when Claude relaunches an earlier dynamic workflow run and the saved results for that run can't be found at all. A dynamic workflow is a script that orchestrates many subagents. The error can appear in both local and cloud sessions. Claude Code fails the relaunch instead of silently beginning again, so the fix is to ask Claude to start the workflow over as a new run.